**I was taught that type erasure wipes out generics in Java, so I've avoided `List<Book>` in my Claude structured outputs classes entirely. Necessary?**

No, generic fields are fine. Java retains generic type information for fields in the class's metadata, so the Claude Java SDK can derive a JSON schema from one:

```java
static class BookList {
    public List<Book> books;
}
```

Here `Book` is another schema class of yours, and `BookList.books` yields a schema. What you were taught holds in other scopes, where erasure does apply. A local variable declared as `List<Book>` has the same type as that field, yet a valid JSON schema cannot be derived from it. Keep the generic type on a field of the class you pass to `outputConfig`.